The Claude Help Center has an icon in the lower right corner of every page that opens the support messenger. Clicking it lets a user start chatting with Fin, Anthropic's AI support bot. This entry point works for any account type, and it applies to users who are logged in to their Claude or Console account.